# Questions from a developer new to MCP tunnels

These questions come up when someone with the developer role joins a team that uses MCP tunnels, a research preview feature of Claude Platform that connects agents to MCP servers in a private network.

**What can I do on the MCP tunnels page?**
The developer role gives view access in the Claude Console: you can see the **MCP tunnels** page and each tunnel's details, but not change them. Creating and archiving tunnels, rotating the token, and managing certificates all need the organization's admin role.

**We no longer use one of our tunnels. What do I ask an admin to do?**
Give them the tunnel's name and its workspace. The admin opens `platform.claude.com/workspaces/default/resources/mcp-tunnels`, uses the workspace picker in the sidebar to select the workspace holding the tunnel, opens that tunnel's row menu, and chooses **Archive**.

**Can we archive it as a trial and restore it later?**
No. An archive is permanent, and the tunnel ceases to accept connections right away, so settle the question before making the request.

**Where does a tunnel show up once it has been archived?**
It stays on the **MCP tunnels** page. Set the list's filter to **Archived** or **All** and the tunnel appears.

**Our other services run on Kubernetes. Can the tunnel stack run there too?**
Yes. The tunnel stack, which runs inside your network and dials in using the tunnel token, installs on a Kubernetes cluster through the Anthropic Helm chart. The Helm deployment supports both programmatic access, where the stack uses Workload Identity Federation to fetch the token and register a CA certificate automatically, and the manual flow, where you supply the token and server certificate as secrets.